Marisol analyzes sales data with Claude Code. Four plugins from her claude.ai account arrive in her terminal sessions, where she signs in with that account. Three are useful. The fourth, called `slide-helper`, only matters for her presentation work, and she would like it gone from the terminal.

Setting `syncClaudeAiPlugins` to `false` would be too broad, since it stops Claude Code from downloading and loading all of the account's plugins. Claude Code loads each plugin synced from claude.ai under the name `<name>@synced`, and that name can be switched off individually: she sets `"slide-helper@synced": false` in the `enabledPlugins` setting. The general form is `"<name>@synced": false`.

This method applies to a synced plugin that her organization doesn't require. The `syncClaudeAiPlugins` setting itself requires Claude Code v2.1.273 or later.